Unlevered free cash flow, in the model Claude prepares for an equity research valuation, is net operating profit after tax (NOPAT) with one addition and two deductions. Depreciation and amortization is added, while capital expenditures and the change in net working capital are taken out, and the template shows both deductions in parentheses. NOPAT itself follows from two rows above it, EBIT (earnings before interest and taxes) and the tax rate. This sequence is laid out in the DCF Inputs tab of the initiating-coverage skill, in the equity-research plugin of Anthropic's anthropics/financial-services repository.